# Briefing for schedulers: reading a proposed move

**What is producing the proposal.** Schedule suggestions in Anthropic's Claude for Manufacturing plugin can come from the daily-production-report skill. The skill has Claude load a reference file, `reschedule-scope.md`, ahead of any proposed schedule move. The plugin lives in the GitHub repository `anthropics/claude-plugins-official`. According to its README it is a reference implementation, is not actively maintained, and comes AS IS with no warranty.

**What you should find in it.** The reference file lists four required parts:

1. The move, including the changeover it implies for the cell receiving the job.
2. What the move displaces.
3. What still misses after the move.
4. What was checked, and what was not.

By the skill's own standard, a proposal lacking any one of these is not actionable and should not have been offered to you.

**Where your judgment comes in.** The file has a heading for the fourth part, "The honesty requirement." Suppose a move was followed through due dates but nobody looked at tooling availability, operator certification or material on hand. The file calls that a partial check and holds that saying so is what keeps it useful. With the checked and unchecked items both listed, you can accept or reject the move without rebuilding the analysis, and you know how much of your own judgment is still required. The file's concern about a bare proposal, one with no such list, is that its reader will either over-trust it or ignore it.

**What has happened to your schedule.** Nothing has changed in it. The proposal is a draft addressed to you. The skill never applies it to any system and writes nothing to a system of record.